**Q: List telemetry destinations and delete one, Anthropic TS SDK. Methods and return types?**

Both are on `client.organization.telemetryDestinations` in the Anthropic TypeScript SDK:

```ts
const destinations = await client.organization.telemetryDestinations.list({ ...params });
const deleted = await client.organization.telemetryDestinations.delete(destinationID);
```

`list({ ...params })` returns a `TelemetryDestinationsPageCursor` and calls GET /v1/organizations/telemetry_destinations. `delete(destinationID)` returns a `DeletedTelemetryDestination` and calls DELETE /v1/organizations/telemetry_destinations/{destination_id}. The destination's ID is the only argument to `delete`. To take a single workspace off a destination instead of deleting the destination, use the separate method `client.organization.telemetryDestinations.workspaces.remove`.